Gareth, a systems administrator at a publisher, locked Claude Code down to three company tool connections. During a spot check he sees extra entries in an editor session and in the desktop app, and he suspects his rollout failed.

It may be working as designed. With `managed-mcp.json` deployed, Claude Code still loads several kinds of MCP servers. The servers the file defines load, and so do servers provided through the `managedMcpServers` managed setting. In-process servers registered by the app that started the session also load. Examples are the VS Code extension's own server, the desktop app's connectors, and the servers users add to the desktop app. The built-in Claude in Chrome server loads if the administrator allows it alongside the managed set. Gareth can compare the extra entries against these categories before assuming that the file was missed.